Users of a market-research agent stare at a spinner during long runs, so the developer wants a status line without showing the model's reasoning. A first attempt filtered summarized thinking text by keyword, which was guesswork: with `display` set to `"summarized"`, nothing tells a progress update from reasoning.

The Claude Messages API has a better fit in the `"updates"` value of `thinking.display`, the field that sets which text thinking blocks hold:

```json
{"thinking": {"type": "adaptive", "display": "updates"}}
```

With `"updates"`, reasoning blocks are empty and progress update blocks hold summary text. Any text in a thinking block can therefore go straight to the status line, and the keyword filter can be deleted. This value is in beta, and the request needs the `thinking-display-updates-2026-08-18` beta header. What Claude generates and what is billed stay the same.